**Will Claude Sonnet 5.5 obey something like "tell me the plan first, recap when finished," or do I need harness code for that?**

A system prompt instruction works. Claude Sonnet 5.5 follows requests for updates at set points, such as one line about what it is about to do before its first tool call and a short recap at the end. These updates are most helpful in human-in-the-loop work, where a person follows the agent as it goes.

Before you add the request, read through the prompt for anything that holds updates back. A line like "hold all findings for the final response" should be removed first.